**Correct class for detecting a `messages.stream()` object? Python, `anthropic` 1.x.**

Use `MessageStream` from `anthropic.lib.streaming`, or `AsyncMessageStream` from the same module for async code.

```python
from anthropic.lib.streaming import MessageStream

with client.messages.stream(...) as stream:
    assert isinstance(stream, MessageStream)
```

The top-level `anthropic.Stream` class describes something else: the raw stream that `create(stream=True)` returns. Keep a `Stream` check only where the value really is one of those raw streams. On 1.x, `isinstance(x, anthropic.Stream)` returns `False` for an object produced by the `client.messages.stream()` helper, and `anthropic.AsyncStream` likewise fails to match the async helper's object. Decide by looking at which call created the value.